Showback and chargeback reporting for Claude Tag needs a spend figure for each person, which can then be assigned to individuals or rolled up to departments. Organizations on a Claude Enterprise plan get those figures from the Usage and Cost Analytics API, which reports the organization's spend. Its beta cost endpoint can split channel spend by the Slack user for whom Claude did the work, returning a row for each attributed user. The value to group by is `claude_tag_user_id`.